The `CLAUDE.md` of anthropic-sdk-rust prefers generated types to hand-written copies, and where the language generates constants, it says to use them instead of string literals. It also prefers code that passes through what it doesn't handle, because such code needs no complete list of generated fields, variants or names. A hand-written list needs a tripwire test, which compares the list with the generated type it came from, only where a missed member would cause a bug. A new field dropped quietly is the example given.